# Decision Guide: Choosing Between Similar Zoom Phone Endpoints

Several Zoom Phone API operations look alike. This guide separates them using the endpoint inventory, `phone.md`, in the rest-api skill of the Zoom plugin for Claude.

**Adding phone numbers: for what purpose?**
For an account's customized outbound caller ID, POST to `/phone/outbound_caller_id/customized_numbers`; GET and DELETE on that path list and remove those numbers. They belong to the four-operation Accounts tag, along with `GET /phone/account_settings` for listing account settings. To give numbers to an auto receptionist, use `POST /phone/auto_receptionists/{autoReceptionistId}/phone_numbers`.

**Unassigning auto receptionist numbers: one or all?**
DELETE on `/phone/auto_receptionists/{autoReceptionistId}/phone_numbers` unassigns every number. Appending `/{phoneNumberId}` limits it to one.

**Changing an auto receptionist's policy: the policy or a subsetting?**
GET and PATCH on `/phone/auto_receptionists/{autoReceptionistId}/policies` read and update the policy. Subsettings sit one level down at `/phone/auto_receptionists/{autoReceptionistId}/policies/{policyType}`, where POST adds, PATCH updates and DELETE removes.

**Adding audio: which POST?**
`POST /phone/users/{userId}/audios` (`AddAnAudio`) adds an item for text-to-speech conversion, while `POST /phone/users/{userId}/audios/batch` (`AddAudioItem`) adds audio items. GET on `/phone/users/{userId}/audios` lists items, and a single item is fetched, updated or deleted at `/phone/audios/{audioId}`.

**Unsure of a path name: which file?**
Use `phone.md`, which exists for endpoint discovery and inventory. The skill's `examples/` folder covers orchestration patterns and is not canonical for path names.